**Q: When a download finishes, which result reports it, and should I always include where the file was saved?**

With the browser use tool (`browser_toolset_20260801`), add a `download_completed` entry to `state_changes` in the `browser_state` block of whichever call is in progress when the file finishes. It takes `download_id` and `url`, with `path` and `size_bytes` optional:

```json
{
  "type": "download_completed",
  "download_id": "dl-1",
  "url": "https://example.com/pricing/price-list.csv",
  "path": "/home/user/downloads/price-list.csv",
  "size_bytes": 48213
}
```

Don't send `path` by default. It belongs there only if some other tool in the same environment, such as the bash tool or `file_upload`, can read the file at that location. If none can, omit it; the `download_id` you assigned is then the sole identifier for the download.